**Files API: contents in one place, details in another**

The Files API is something you turn on in self-hosted Claude Managed Agents, and it divides each file between two locations that you run.

| Part of the file | Where the server keeps it |
| --- | --- |
| Contents | Your file store, either a bucket or a directory |
| Name, size, and owner | Your database |

The database therefore describes a file without holding what's inside it.